**Too many items, mandatory checks, or a recurring process**

Some tasks involve more items and sources than one context window can hold. Others require verification that nobody can afford to skip, and others are processes that will run again. Any one of these conditions is a reason to go beyond a single agent or a few subagents in Claude Code. The feature for them is the dynamic workflow, a script-driven orchestration of many agents that uses substantially more tokens in exchange.